**Q: I have sandboxing turned on in Claude Code, so any mod I install is contained in the sandbox, right?**

No. Claude Code mods, the plugins whose JavaScript or TypeScript event handlers run inside Claude Code, aren't sandboxed. When you turn sandboxing on, what the sandbox isolates is the Bash commands that Claude runs. A process that a mod starts runs outside that sandbox. The mod runs with your permissions, so it can read and write files wherever your user account can, start programs, and make network requests. Don't count on the sandbox setting when you decide whether a mod is safe to install. Base that decision on whether you trust the author and the marketplace.